Claude Code in the Code tab of Claude Desktop is covered under Anthropic's Business Associate Agreement (BAA) when a Claude Enterprise organization has the HIPAA configuration applied. It is one of the places that count as local mode, meaning a session on a member's own computer. The tab is off by default, and it stays off until an Owner turns on Desktop in Organization settings > Claude Code.